**Minimum activity for an MCP Interest Group**

*How active does an IG need to be? Are live calls mandatory?*

Live calls are one option, not the only one. SEP-1302, a Model Context Protocol proposal created on 2025-08-05 and now a Final historical record, set two expectations for an Interest Group (a discussion group that collects problems MCP might solve), joined by "and/or". The group should have at least one substantive thread or conversation per month, and/or a live meeting attended by 3 or more unaffiliated individuals. A group can therefore meet expectations with the monthly substantive conversation, with the live meeting, or with both. For the meeting route, the attendees who count must be unaffiliated.